Qlane, a testing connector in the Claude marketplace, lists three actions that a user can take to get testing under way. The user can turn a diff into a test plan, start a test run, or start a QA baseline. A QA baseline, as Qlane's listing describes it, explores the app and writes the app's test cases.